**Two credentials for the same host in Claude Tag, one on the workspace and one on a channel. The channel one gets a 403. Does it fall back?**

No fallback happens. When Claude Tag holds two credentials for one host, the narrowest scope supplies the one it uses: a channel's credential beats the workspace's, and the workspace's beats the one on the Slack page, which is the organization-wide root scope. In your case the channel credential wins in that Slack channel. If the winning credential returns a 401 or a 403, Claude Tag does not quietly retry with the next one up, so the workspace credential won't rescue the request.